A school secretary named Tobias needs a field trip permission form filled in. Most of the blanks were located automatically, but two circles he can plainly see on the page are missing from the list of detected elements. He asks how those two will get marked.

The pdf skill in the anthropics/skills repository covers this in FORMS.md. For a PDF without fillable fields, the script `extract_form_structure.py` writes the labels, lines and checkboxes it finds to `form_structure.json`, and it can miss some. When Claude sees form fields in the PDF page images that are not in `form_structure.json`, FORMS.md tells it to use visual analysis for those specific fields, following what it calls the Hybrid Approach. The detected fields keep their extracted coordinates, and only the missing ones are located by examining images of the page.